**Q: If I blocklist a site for Claude's web search, can't it still open that site with web fetch? I figured domain controls were search-only.**

Domain controls exist for both tools. Web domain restrictions on Claude Platform are lists of allowed or blocked domains, and they control which sites the web search tool and the web fetch tool can reach. A recipe assistant, for example, could use an allowed list of cooking sites, or a blocked list of sites it should avoid.

The two tools are both server tools, but they do different jobs. Web search lets Claude search the web for current information. Web fetch lets Claude retrieve the full content of web pages and PDF documents at given URLs.